**Reference card: who confirms Claude Opus 5.6 eligibility under Legacy ZDR**

Legacy zero data retention (Legacy ZDR) is one of Anthropic's data handling arrangements for the Claude API. Only some organizations that have it may use Claude Opus 5.6 under it. Read the table from the top and stop at the first row that matches. Skip it for requests that use Enterprise Frontier Safeguards (EFS) and for apps that use App Attest, because these rules don't govern them.

| Your situation | Who confirms | What else applies |
| :-- | :-- | :-- |
| You run a platform that offers Claude to your customers | Your account team | Accept the Platform Zero Data Retention terms, unless earlier signed terms cover the model. Offerings are exempt if the account team confirms you have only non-promptable ones. |
| You use a cloud provider | Your account team; on Amazon Bedrock, AWS can too | Use 30-day retention unless Anthropic has confirmed eligibility. Promptable offerings need the Platform terms first, unless signed terms cover the model. |
| You have an Anthropic account team | That team | Internal use and non-promptable offerings need no added terms. Promptable offerings need the Platform terms first, unless signed terms cover the model. |
| You have no account team | Anthropic, through a Verification Portal application | No application is needed if you already qualify for EFS. Approval isn't guaranteed, and an applicant is covered only once approved. |

The result affects how you read Anthropic's feature eligibility tables, which mark each feature "Yes", "Yes (qualified)" or "No" for Legacy ZDR, EFS ZDR (beta) and HIPAA readiness. Claude Opus 5.6 is a Covered Model, one that otherwise requires 30-day retention. A Legacy ZDR "Yes" holds for it only if your organization qualifies.